The list of layers in Claude Design's properties panel shows a design's layers, such as text, shapes and images, as rows that you move through with the arrow keys. It carries a warning. Delete, Backspace and cut (Cmd+X, or Ctrl+X on Windows) act on whatever is selected on the canvas, which might not be the row you moved to. Press Return (Enter on Windows) on the row first; that selects its layer on the canvas, so the action affects the intended layer.